Before schema details can be retrieved for a Claude prompt, the table names, column names and column types have to be pulled out of the database. For SQLite, the Python notebook in the Claude Cookbook's Text to SQL guide (September 23, 2024) does this in two steps: it lists every table, then asks for each table's columns, taking the name from index 1 (`col[1]`) and the type from index 2 (`col[2]`) of each returned row. The statements behind those steps, here with the guide's `employees` table, are these:

```sql
SELECT name FROM sqlite_master WHERE type='table';
PRAGMA table_info(employees)
```